Collecting attachments only from `user` messages can leave a Claude Enterprise chat export incomplete. When a claude.ai chat continues in a session in the cloud, files that Claude gave the user from that session can be listed on an `assistant` message, in an array of the same name as the one for uploads. In the Claude Compliance API's Get chat messages response, that array is `files`. Its usual contents are whatever the user attached, such as a PDF mockup, an image, a spreadsheet, a document or pasted text, in the form claude.ai stored.